Every morning a ski resort's Python job turns lift and snowfall data into a short report, and lately it fails with a 404. The job calls `client.completions.create()`, the old Text Completions API, with `model="claude-2.1"`. Changing the `anthropic` SDK version cannot cure this: `claude-2.x` and `claude-instant-*` models are retired and return a 404 on any version.

Version 1.x of the SDK also removes Text Completions, so the call moves to the Messages API. A pinned model that is still served may stay. This one is not, and switching to `claude-opus-5-6` gets the job running:

```python
message = client.messages.create(
    model="claude-opus-5-6",
    max_tokens=256,
    messages=[{"role": "user", "content": "Write today's snow report from this data: ..."}],
)
print("".join(block.text for block in message.content if block.type == "text"))
```

The prompt dates from the completions era, so the developer should validate it against `claude-opus-5-6` and tell the team clearly that the model changed.